**Q: Debugging failed deliveries to an Anthropic telemetry destination. Where in `last_error` do I find what my endpoint responded with?**

It isn't there. The `last_error` message, which the `anthropic_telemetry_destination` data source in Anthropic's Terraform provider returns under `delivery_health.traces`, never contains the endpoint's response body, a header value, a network address or TLS details. What you get is a description of the most recent failed delivery, such as `HTTP error (status 503)` or `TLS failure`. To learn the likely cause of each error, consult Anthropic's OpenTelemetry export guide.